Threshold compaction has a single listed route on Claude Models on Google Cloud (Google managed), Microsoft Foundry (hosted on Anthropic) and Microsoft Foundry (hosted on Azure): the Messages API. All three give it beta status. A request opts in with a `compact_20260112` edit in `context_management.edits`, after which the API summarizes older context at a token trigger. Managed Agents is not listed for the feature on any of these three platforms.